# Deciding how to answer `Background this session?` in Claude Code

Pressing `←` in a Claude Code session sends it to the background, where agent view (a research preview feature, opened with `claude agents`) lists it. Sometimes a dialog titled `Background this session?` appears first. It means the session has background work in flight that would stop or be interrupted by the move. You have two answers: confirm to background anyway, or choose `Stay` and let the work finish first. Run `/tasks` to see everything that is running before you decide.

| What triggered the dialog | What the dialog or backgrounding does | Choose `Stay` when |
| :- | :- | :- |
| Work that can't move to the background session, such as a running monitor | The dialog names the work Claude Code would stop and separately counts the tasks that carry over | You still need the work it names |
| A dynamic workflow whose subagents are still running | The dialog says how many subagents are affected, and backgrounding stops them | You don't want those subagents to repeat their work |
| Claude replying on its own to comments on an artifact | Backgrounding stops the automatic replies | You want the replies to continue |

The workflow case involves repeated effort. Subagents stopped by backgrounding do not pick up where they were. They start over from the beginning when Claude relaunches the workflow in the background session.

For work that can't move, read the two parts of the dialog separately. The named items are what you give up by confirming, and the count covers tasks that continue in the background session.